`web-analytics-get-started` and `web-analytics-insights` are two skills in the Windsor.ai for Web Analytics plugin for Claude. The first handles setup and getting to a first answer: signing in to the Windsor.ai web analytics MCP (Model Context Protocol) server and connecting or reconnecting sources such as Google Analytics 4 and Google Search Console. The second reports, ranks, compares and trends website and search performance across sources.